Two gaps in a Claude Code session became visible in Desktop's Code tab and VS Code on November 25, 2026, with version 2.1.332. If a resumed session's earlier messages weren't loaded, a notice says so, matching what the terminal was already displaying. If part of a session failed to save, a warning explains how to save it using `/compact`.